**Claude can't be run in our own data center, correct? I've always assumed there's no on-premises route.**

There is one, through AWS AI Factories. They let customers run Claude on premises, meaning that you access Claude's family of models in your own data center. The detail to note is who handles the infrastructure: AWS builds it and AWS operates it, even though it sits in your facility. Anthropic presents Claude via AWS AI Factories as one of its new ways to build with Claude on AWS, giving customers more choice in where they deploy Claude.